# Study card: from `gh` command to colored label in Claude Code's agent view

Agent view (`claude agents`, research preview) links each background Claude Code session's row to the pull requests it works on. How the link is found depends on what Claude ran.

| Claude's action | How Claude Code finds the pull request |
| :- | :- |
| Edit, comment, close or mark ready with `gh` | It takes the one named in that command's output |
| `gh pr checkout`, or a push to a branch | It runs a branch lookup with `gh pr view` and links the open pull request |
| A `gh` command whose captured output names none | It creates no link |

`gh pr merge` commonly falls in the third row, since its result is printed only to an interactive terminal.

**Push first, pull request later.** The order is not a problem. The branch lookup is repeated after up to five subsequent `git`, `gh`, `glab` or `curl` commands in the same directory. A pull request that Claude creates through the GitHub REST API after pushing is therefore linked when one of those retries finds it.

**Reading the color of a GitHub pull request number.**

* Green: checks passed, with no review blocking.
* Yellow: checks or review pending, or checks failed.
* Purple: merged.
* Grey: draft or closed.

When a task ends in a pull request, this label is the place to check the result. Review and merge once the number turns green.

**More than one link.** The label switches to a count such as `3 PRs` and takes its color from the open pull request most in need of attention. Press `Space` on the row to open the peek panel and see every one.